`@zoom/meetingsdk-react-native`, the React Native wrapper for the Zoom Meeting SDK, has two documented support boundaries concerning the framework. According to the React Native setup guide in the Meeting SDK skill of the partner-built Zoom plugin (anthropics/knowledge-work-plugins on GitHub), React Native support is currently documented up to version `0.75.4`. The same guide states that Expo is currently not supported.